**One MP4 from separate Zoom raw video and audio files**

A bot using the Zoom Meeting SDK for Linux may end up with video in `video.yuv` and sound in `audio.pcm`. To get one `output.mp4` containing both, the Zoom plugin's guide supplies the two files as inputs to the same run, describing the video with `-video_size 640x360 -pixel_format yuv420p -f rawvideo` and the audio with `-f s16le -ar 32000 -ac 1`. The tool for the job is ffmpeg:

```bash
ffmpeg -video_size 640x360 -pixel_format yuv420p -f rawvideo -i video.yuv -f s16le -ar 32000 -ac 1 -i audio.pcm -c:v libx264 -c:a aac -shortest output.mp4
```